Five tools make up what Claude can call when it is connected to Omega Point for portfolio analytics. Three of them have no "write" in their names, and two do:

```
describe_tool
list_tools
run_tool

list_write_tools
run_write_tool
```

Together these are the complete set shown under "Tools" for the Omega Point connector on the Claude marketplace, a connector from the investment platform for hedge funds, asset managers and allocators.